**Output that ends with `max_tokens` left over**

A long document goes to Claude through the Messages API, and the answer is cut off even though the `max_tokens` limit was not reached. The model's context window filled up first. What came back is a valid but truncated response, and its stop reason is `model_context_window_exceeded`. This signal lets an application ask for as many tokens as possible with no exact count of the input. It is available on Claude 4.5 and later, or on earlier models with the `model-context-window-exceeded-2025-08-26` beta header.